**The three items in a Claude Tag pipeline digest prompt**

A Claude Tag weekly pipeline digest prompt can name three items that cover what moved, what is stuck, and what is coming due:

```text
@Claude every Monday at 9am, post a pipeline digest: deals that moved stage last week, deals stalled more than two weeks, and renewals due in the next 30 days.
```

Because the prompt spells out those three items, the digest in the Slack channel reads the same way every Monday.